Comparing what three groups of students will do is tiring when each group gets its own block of paragraphs. An instructional coach who reviews many economics plans wants to read across the groups side by side.

Anthropic's `k12-lesson-differentiation` skill tells Claude to write the Tier Design section of a social studies teacher plan as one `table` block, never as three labeled paragraph stacks. The columns are Below (Group A), At (Group B) and Above (Group C). The rows are Entry point / grounding, Scaffolds / extension, Conferring move and Worksheet tasks, and a cell may hold "—" where a field doesn't apply to that tier.

One note-style `callout` comes after the table. It is a misconception watch that gives the pattern to look for and a teacher prompt, in at most 2 sentences for each tier that needs one.